**Checking proxy requirements before deploying Claude Code to Claude for Government**

Before rolling out the Claude Code command-line tool against Claude for Government (an early access offering), IT administrators should check whether their network proxy relies on a particular Claude Code setting. Once users complete the gateway sign-in, the organization's settings disable that setting no matter where it was configured, so it is not available to the proxy setup. The setting is `proxyAuthHelper`, and agencies that depend on it should contact their Anthropic representative about it ahead of deployment.